**I'm new to this and own our finance team's Claude rollout. Before anyone writes a `SKILL.md`, what am I supposed to be doing?**

You are in the planning step, the first stage of the enterprise lifecycle for Agent Skills. Begin with how the team works and look for three kinds of workflow: those that are repetitive, those that are error-prone, and those that require specialized knowledge. In finance, report generation, data validation and audit preparation are places to look.

Next, map each workflow you found to the organizational roles involved. Finally, determine which of them are candidates for Skills. The result is a list of candidate workflows tied to roles, which feeds the following step, create and review, where authoring and security review take place.